After rolling out a new planning tool, IT lead Bongani wants to know who in the organization has actually approved its request to connect. His survey got four replies.

The Claude Compliance API activity feed records each approval. The `platform_oauth_connection_granted` activity type means that a member of the organization approved an OAuth app's request to connect, which created a new OAuth connection. A connection is the consent given to the app.

```
GET /v1/compliance/activities?activity_types[]=platform_oauth_connection_granted
```

Each record identifies the new connection with `oauth_connection_id`, a tagged ID. It also includes `oauth_client_id` for the app and an `actor`. Bongani keeps the records whose client ID matches the planning tool, and he continues paging until `has_more` is `false` so that his count is complete.